Tenants of a self-storage company upload signed rental agreements, and the Java backend keeps each PDF as a base64 string in its database. The developer has been running a text extractor over them and pasting the output into prompts for Claude.

The Claude Java SDK accepts the PDF itself. Its type for PDF input is `com.anthropic.models.messages.DocumentBlockParam`, and the builder's `.source(...)` takes a `Base64PdfSource` for data that is already base64-encoded, which matches what this database stores.

```java
import com.anthropic.models.messages.DocumentBlockParam;

DocumentBlockParam doc = DocumentBlockParam.builder()
    .source(Base64PdfSource.builder().data(base64String).build())
    .title("My Document")   // optional
    .build();
```

Here `base64String` holds the encoded agreement. The `.title(...)` call is optional, so it can be dropped for uploads that have no useful name. To send the block, wrap it with `ContentBlockParam.ofDocument(doc)` and pass it in a list to `.addUserMessageOfContentBlockParams(...)`.